Gareth is building a directory of regional farmers' markets. The opening hours he needs are scattered across dozens of web pages, and he has been saving each page by hand and feeding the text to Claude Code. He'd prefer that Claude pull content from the sites as part of the work.

The `firecrawl-mcp-server` adds web scraping capabilities to Claude. Like other MCP servers, it connects through the Model Context Protocol (MCP), which lets Claude Code go beyond Claude's built-in capabilities by using tools from external programs. Gareth registers it in the terminal with the server's name and the command that starts it:

```bash
claude mcp add [server-name] [command-to-start-server]
```

When Claude Code next starts up, its built-in MCP client connects to the server automatically, and web scraping becomes something Claude can do for the directory project.